When someone asks Claude how a feature, extension, SQL statement, system variable or error message works in VillageSQL, which is MySQL with extensions, the answer can be drawn from the documentation published at villagesql.com/docs. The VillageSQL Skills plugin in the Claude marketplace contains a skill intended for exactly these questions, and its name is `vsql-docs`.